A solo developer making a board-game rules helper has swapped models three times to get past a session-creation failure, and nothing has changed. The response is still a 400 with the code `async_tools_unsupported`, and its message contains `is not available for this session`.

That wording points to availability. In Claude Managed Agents, which is in beta under the header `managed-agents-2026-04-01`, it appears when a session is requested with the `async_tools` field and Anthropic doesn't offer async tools to the caller, doesn't offer them for that session's configuration, or has stopped offering them.

The developer can remove `async_tools` from the request (spelled `asyncTools` in the Java and PHP SDKs, `AsyncTools` in C# and Go) and create the session without async tools, or contact support. An unsupported model produces the same error code with another message, `does not support async tools`.